**Worked example: reading zero workers from the queue statistics**

An operator creates a session in a self-hosted environment of Claude Managed Agents (beta), and nothing happens. No failure arrives, because a session that no worker claims simply stays queued and keeps waiting. From a machine other than the worker host, authenticated with the organization API key, she reads the work queue statistics with the Python SDK:

```python
import os

import anthropic

client = anthropic.Anthropic()

stats = client.beta.environments.work.stats(os.environ["ANTHROPIC_ENVIRONMENT_ID"])
print(f"depth={stats.depth} workers_polling={stats.workers_polling}")
```

Suppose it prints `depth=1 workers_polling=0`. The `depth` field counts items waiting to be claimed, and `workers_polling` counts workers that polled in the last 30 seconds. (Java and PHP spell the second field `workersPolling`; C# and Go use `WorkersPolling` and `Depth`.) One item is waiting, and no worker has been counted.

Two checks follow, and she runs each one that fits her worker.

*Does the worker authenticate with an environment key?* Then `ANTHROPIC_ENVIRONMENT_KEY` and `ANTHROPIC_ENVIRONMENT_ID` must both be set on the worker host. She does not add `ANTHROPIC_API_KEY` there, since that would expose an organization-scoped credential to agent tool calls.

*Did her team write the worker themselves?* Then its poll requests must carry the `Anthropic-Worker-ID` header. The statistic includes only workers that send it, so a hand-written worker without the header leaves `workers_polling` at 0.

In this example, the environment ID was missing from the host's service configuration. Once it is set and the worker restarts, the worker polls, claims the waiting item, and the session runs.